A platform on Claude Platform that wants to stop covering one of its customers with Enterprise Frontier Safeguards (EFS) starts by rerouting that customer's requests so they no longer run under EFS. What follows depends on whether zero data retention (ZDR) is planned. Without ZDR, the eligibility mark comes off the customer's user profile, either by removing it directly or by deleting the profile. With ZDR, the mark stays. Traffic first and mark second is the procedure for ending EFS for a customer.